**Worked example: from 28 operations to 17 path templates**

The Number Management reference in the Zoom plugin (part of Anthropic's `anthropics/knowledge-work-plugins` repository) states that the Zoom Number Management API has 28 endpoint operations, 17 path templates and 6 tags. An operation is a method paired with a path, and a tag is a group of operations. Counting tag by tag shows how the totals arise.

Cloud Peering Provider Exchange has 5 operations on 2 paths. The path `/number_management/peering_numbers` carries four methods: GET (`listPeeringPhoneNumbers`), POST (`addPeeringPhoneNumbers`), PATCH (`updatePeeringPhoneNumbers`) and DELETE (`deletePeeringPhoneNumbers`). The fifth operation is GET `/number_management/carrier/peering_numbers` (`Listpeeringphonenumbersforprovider`), which lists peering phone numbers for a provider.

Phone Plan has 1 operation on 1 path. GET `/number_management/plan` (`Listphonenumberplaninformation`) lists phone number plan information.

Setting has 4 operations on 4 paths, all of them GET requests:

- `/number_management/ported_numbers/orders` lists ported numbers.
- `/number_management/ported_numbers/orders/{orderId}` returns ported number details.
- `/number_management/sip_groups` lists SIP groups.
- `/number_management/sip_trunks` lists BYOC SIP trunks.

Those three tags account for 10 operations on 7 paths. The other three add the rest: Phone Numbers has 6 operations on 4 paths, SMS Campaigns has 4 on 3, and SMS Consent has 8 on 3.

The operations sum as 5 + 6 + 1 + 4 + 4 + 8 = 28. Taking the tags in the same order, the paths sum as 2 + 4 + 1 + 4 + 3 + 3 = 17.